**Q: Why does Claude Fable 5.2 charge the same $0.20 for a cached read as Claude Opus 5.6, when its input price is double?**

The two models apply different multipliers to their base input price. A cache hit or refresh (reading a prompt prefix from the prompt cache, which also refreshes it) is priced in three ways across Claude models:

- **0.025x base input:** Claude Fable 5.2, Claude Mythos 5.2, Claude Fable 5.1 and Claude Mythos 5.1
- **0.05x base input:** Claude Opus 5.6, Claude Opus 5.5, Claude Sonnet 5.6 and Claude Sonnet 5.5
- **0.1x base input:** the standard multiplier, used by all other models

Claude Fable 5.2 works out to $8 × 0.025 = $0.20 per million tokens, and Claude Opus 5.6 to $4 × 0.05 = $0.20 per million tokens.